Moving a Claude API workload from a VM to Kubernetes changes how spiffe-helper reaches the Idira Secure Workload Access (SWA) Agent. The VM and bare-metal path `/run/swa-agent/api.sock` gives way to `/tmp/swa-agent/public/api.sock`. The sidecar also needs a `hostPath` volume exposing `/tmp/swa-agent/public` at that identical path; mounting the whole directory in place of the socket file lets the mount survive an agent restart. In `helper.conf`, the setting that holds the socket path is `agent_address`.